**Superclock plugin for Claude: which address does it connect to?**

It connects to `mcp.superclock.app`. The Superclock plugin, listed in the Claude marketplace for setting real alarms on an iPhone from a conversation, includes a connector that carries the same name as the plugin, Superclock. In the plugin's "What's included" list, that entry reads "Connects to mcp.superclock.app". The connector is one part of the package. Alongside it the plugin includes three skills, named `superclock-alarms`, `superclock-cannot-do` and `superclock-onboarding`, which cover alarm and timer tasks, Superclock's limitations and first-time setup.